**Q: I want the Anthropic-hosted variant of a Claude model that Microsoft Foundry offers both ways. I assume the quick default deploy will ask me which one?**

It won't ask. In the new Foundry portal, **Deploy** followed by **Default settings** automatically configures the deployment as Hosted on Azure whenever the model is available in both hosting options.

To get Hosted on Anthropic, select **Deploy** on the model card and then **Custom settings**. Expand **Model version settings**, open the **Model version** dropdown, and choose the version carrying the label of the hosting option you need. Don't look for a second card for that variant: the catalog shows each model one time, however many hosting options it supports.